Two problems out of 20 accounted for 43% of the spend in one research run, which shows how a few hard tasks can dominate Claude API cost even without failures. Failures add to the effect, because the tasks a cheap model gets wrong are the ones that determine the bill. A comparison on ordinary tasks hides this, since models perform alike there and the lowest price appears to win. Evaluating candidates on the hardest tenth of the traffic avoids the error; the practice is called pricing the tail instead of the median.